**Do all tiers keep the same NGSS dimensions under `k12-lesson-differentiation`, or can one be dropped for struggling students?**

None may be dropped. Rule R2 (Three-dimensional scope preservation) of the skill's science reference in anthropics/k12-teacher-skills requires every tier to address the original Performance Expectation. Every SEP (science and engineering practice), CCC (crosscutting concept) and DCI (disciplinary core idea) element must appear in all tiers, including the hard cases.

For states other than Texas, R2 calls all three dimensions of the Next Generation Science Standards (NGSS) non-negotiable. Each tier's task uses the same foregrounded practice or practices, applies the same crosscutting concept lens and targets the same disciplinary core idea. If a lesson foregrounds "Constructing Explanations," for example, every tier constructs an explanation.